The all-scopes test user is a temporary Keycloak user for checking a realm that accepts workload authorization grants from a self-hosted Claude Managed Agents deployment. It is created with the ordinary steps for adding an agent: add a user with no group, assign roles, and link the user to the agent through the identity provider. The difference is that it receives the role of every scope. Anyone able to start the test agent's sessions thereby holds every scope, so the user has to be deleted after any testing.